**How to interpret two profile-grant warnings in srt on Windows**

Anthropic Sandbox Runtime (`srt`) has an alpha Windows feature that grants sandboxed commands read access to parts of the user's profile and writes denies on exclusions. Some objects resist change, such as the Windows Installer cache, which the user does not own, or a directory whose owner is denied reading. The grant still succeeds and is complete in those cases, and it says what it did.

**Step 1: get the report.** It appears in the grant's result and on the command line, and later through `getWindowsProfileReadStatus()` or this command:

```
srt-win profile status
```

**Step 2: for `profile_exclusion_unverifiable`, read two fields.** `getWindowsProfileReadWarnings()` returns this warning for `unverifiable` items. Each is an exclusion whose deny could not be written and which could not be examined, so nobody established whether the sandbox account is kept out. The `cause` field names one of four reasons: you may not read the access list, the sandbox account is not known, the path is not on a local drive, or the look failed. The `callerReads` field says whether you can read the content. If you can read it but cannot see its access list, it is treated as readable to sandboxed commands and reported with the `unprotected` items, because what admits you is as a rule a group that includes the sandbox account. For the rest, the warning states what is known and promises nothing. Sessions start in both cases.

**Step 3: for `profile_stale_allow`, treat the path as readable.** A `staleAllow` item was granted by an earlier run and is no longer part of the grant. It is not on the exclusion list, and the old allow could not be removed, so the path stays readable through that entry.